The "Team and Enterprise plans" collection in the Claude Help Center (support.claude.com) splits its articles into seven sub-collections:

1. Plan overviews
2. Get started
3. Billing
4. Admin management
5. Analytics and usage
6. Capabilities
7. Security and compliance

Together these seven groups organize the material on setting up a workspace, adding seats, and administering Claude across an organization on a Team or Enterprise plan.